# Briefing: How Media Reaches the AI Pipeline in a Zoom Meeting Bot

**Subject.** The meeting-bots guide of the Zoom plugin, a partner-built Claude plugin in the anthropics/knowledge-work-plugins repository.

**What a bot is for.** In the guide's terms, meeting bots are headless applications that take part in Zoom meetings as participants. They record, transcribe, run AI processing in real time (sentiment and summarization are the examples given) or carry out automated interactions.

**Where the media goes.** The bot runs on Linux with the Zoom Meeting SDK and sits between two other components. On one side it exchanges data with the Zoom meeting and receives raw audio and raw video. On the other side it feeds an AI pipeline responsible for transcription and analysis.

**How the bot gets the media.** The link between meeting and pipeline is a pair of subscriptions, made once raw recording has been started. Each one registers a delegate, an object whose callbacks receive the raw data:

```cpp
GetAudioRawdataHelper()->subscribe(new AudioRawDataDelegate(), true);

IZoomSDKRenderer* renderer = nullptr;
createRenderer(&renderer, new VideoRawDataDelegate());
renderer->setRawDataResolution(ZoomSDKResolution_720P);
renderer->subscribe(activeSpeakerUserId, RAW_DATA_TYPE_VIDEO);
```

The audio subscription goes through the helper returned by `GetAudioRawdataHelper()`, with `true` as its second argument. The video subscription goes through an `IZoomSDKRenderer` obtained from `createRenderer`. In this pattern the renderer is configured for 720p with `ZoomSDKResolution_720P` and is pointed at one user, identified by `activeSpeakerUserId`, with the data type `RAW_DATA_TYPE_VIDEO`.